**A minimal loop to sanity-check a finished batch**

*Hi all! My first Claude message batch has ended, and before I write real processing I just want to print one line per successful request. Could someone show the basic PHP?*

This loop for the Claude PHP SDK prints each successful request's ID and its stop reason:

```php
foreach ($client->messages->batches->resultsStream($batch->id) as $entry) {
    if ($entry->result->type === 'succeeded') {
        echo $entry->customID, ': ', $entry->result->message->stopReason, "\n";
    }
}
```

`resultsStream()` yields one `$entry` at a time. The `if` skips entries whose type is `'errored'`, `'canceled'` or `'expired'`, so those produce no line. `$entry->customID` is the label you assigned when creating the batch, and `$entry->result->message` is the response, from which `stopReason` is read. The lines may print in a different order than you submitted the requests.